Suppose a team has several agents on Claude Managed Agents, Anthropic's hosted agent service, and all of them suit the same sandbox. The team does not have to describe that sandbox once per agent, because the sandbox definition stands apart from each agent's model, prompt, skills and tools and can be shared among agents. This shareable sandbox definition is the environment config.